**Self-test: five true-or-false items on Claude Managed Agents**

**1. An archived session can be reopened for more work later.**
False. The SDK call `client.beta.sessions.archive(sessionId)` leaves the session read-only, and there is no unarchive. Its counterpart, `client.beta.sessions.delete(sessionId)`, is permanent as well, so both are reserved for cases where the user explicitly asks.

**2. After an agent is archived, a new session can still be created from it.**
False. New sessions cannot reference an archived agent or an archived environment, and archiving either cannot be undone.

**3. A `span.model_request_end` event contains nothing besides token counts.**
False. Alongside the `model_usage` token counts, it has an `id`, its `type`, a `processed_at` timestamp, an `is_error` boolean and `model_request_start_id`. The last of these holds an event ID, such as `"sevt_123"`.

**4. A research agent fetched several web pages, yet `web_fetch_requests` reads 0, and nothing is broken.**
True. The `session.usage` event lists `web_search_requests` and `web_fetch_requests` under `server_tool_use`. Because web fetch is not metered, the second count is only informational and currently always stays at 0.

**5. If three threads each report a `list_cost` in their own `usage`, the session's cost is the sum of the three.**
False. Per-thread `usage` does carry `list_cost` and `active_seconds`, but the session total also covers session running time, and every figure is rounded on its own. When the two disagree, the session's number is the authoritative one.